**An API change needs edits on the server and in the web client. I thought a Claude Managed Agents session was limited to a single repository, so must I merge them into a monorepo?**

No merge is needed. A session in the Managed Agents beta can mount several repositories: add one `github_repository` entry per repo to the `resources` array of `$client->beta->sessions->create`. Every entry carries its own `url`, `mount_path` and `authorization_token`. In PHP:

```php
$resources = [
    [
        'type' => 'github_repository',
        'url' => 'https://github.com/org/frontend',
        'mount_path' => '/workspace/frontend',
        'authorization_token' => 'ghp_your_github_token',
    ],
    [
        'type' => 'github_repository',
        'url' => 'https://github.com/org/backend',
        'mount_path' => '/workspace/backend',
        'authorization_token' => 'ghp_your_github_token',
    ],
];
```